Expect tunnel clients to drop when an Owner deals with one particular leak on a research preview MCP tunnel in Claude Enterprise. The credential involved can't be revoked, since no **Revoke** option exists for it, so the way to respond is to rotate it, and every client using it is disconnected as a result. Contacting the Anthropic account team is part of the same response. The credential handled this way is the tunnel's **Beta token**.